Priya, a graduate student, reads long articles on her iPhone and keeps pasting them into Claude with the same request for a summary. A shortcut built on the "Ask Claude" action from Claude for iOS (iOS 18 and above) does this from the Share button.

1. Open the Shortcuts app and tap "+".
2. Add the "Share" action and select an input type.
3. Add the "Ask Claude" action.
4. Give it a prompt like "Please summarize the following text: [Shortcut Input]".
5. Name the shortcut, for example "Summarize with Claude".
6. Optionally, add the shortcut to the Share Sheet for easy access.

Priya can then select text anywhere in iOS, tap the Share button, and choose "Summarize with Claude" to get an instant summary. The messages count toward her overall usage limit.